Reading Claude's proposal for reorganizing her lab's data-cleaning scripts, Dr. Okafor agrees with most steps but objects to the third. She was about to retype that step into the chat along with her corrections.

She can comment on the plan itself. In the Claude Code VS Code extension's **Plan** permission mode, where Claude waits for approval before making changes, the finished plan opens in the editor as a Markdown document. She adds inline comments to that document to give feedback before Claude starts. Then she goes to the approval prompt in the chat panel and either accepts the plan or sends her feedback.

If she loses track of the plan, she can bring it back while still in plan mode by typing this in the prompt box:

```text
/plan
```